**I've got MongoDB running on my own server at home. Will the MongoDB Atlas (Managed MCP) plugin for Claude connect to it?**

No. MongoDB Atlas (Managed MCP), a plugin listed in the Claude marketplace, connects only to MongoDB Atlas clusters, and it reaches them only through the Atlas Managed MCP Server. A database on your own server is a different kind of MongoDB deployment, so the right choice for you is the MongoDB (Self-Managed MCP) plugin. That second plugin is also the one to install when you want to run a local MongoDB MCP Server. The deciding questions are whether your data lives in an Atlas cluster and whether you will use the managed server to reach it.